**Q: Do teardown jobs need migrating too? Ours runs in a `limited` sandbox with our own org's key and removes test environments and session resources.**

That job falls outside the sandbox errors. With a key from the session's organization, Claude Managed Agents (beta) leaves these calls unaffected in a `limited` cloud sandbox:

- Archiving agents, sessions, environments or deployments
- Deleting sessions or environments
- Reading or deleting session resources
- Archiving or deleting vaults or vault credentials

The last item needs care. A removed credential, or each credential in a removed vault, can't be used again, and creating a replacement from the sandbox can fail with any key. When the goal is replacement, make both calls from your own machine, CI or servers.